When the file-processing helper that Samir wrote for his newsroom's data desk crashes, reporters are left stuck and come to find him. He would rather the Claude Code command behind it told them what probably went wrong and what else to try.

Graceful error handling is one of the patterns in plugin-features-reference.md, the command-development reference in Anthropic's plugin-dev plugin:

```markdown
---
description: Process file with error handling
argument-hint: [file-path]
---

Try processing: !`node ${CLAUDE_PLUGIN_ROOT}/scripts/process.js $1 2>&1 || echo "ERROR: $?"`

If processing succeeded:
- Report results
- Suggest next steps

If processing failed:
- Explain likely causes
- Provide troubleshooting steps
- Suggest alternative approaches
```

The `` !` `` syntax runs the plugin script in bash on `$1`, the first argument, with `${CLAUDE_PLUGIN_ROOT}` resolving to the plugin directory. If the script fails, the line prints `ERROR:` followed by the exit code. The prompt then supplies instructions for both outcomes, so a failure is met with a helpful message.